Writing onboarding notes for a map-tile hosting company, a platform developer types, "Everything the terminal assistant sends falls under our key." The company's engineers reach Claude through an internal gateway, which makes that sentence too broad.

On Claude Enterprise with customer-managed encryption keys (CMEK), Claude Code on the CLI is encrypted with the organization's key, message content included. The exception arises when Claude Code connects through an LLM gateway or proxy, meaning a custom `ANTHROPIC_BASE_URL`. In that setup, CMEK does not apply to Claude Code's operational telemetry.

She can correct the note in one of two ways: state the exception, or have engineers switch the telemetry off by setting the `DISABLE_TELEMETRY` environment variable to `1` in their shell:

```bash
export DISABLE_TELEMETRY=1
```